**A user deleted a claude.ai chat last week. Can I pull it back with the Compliance API?**

No. The Claude Compliance API has no way to restore deleted content. Four kinds of removal are permanent as far as the API is concerned: content deleted through the Compliance API itself, chat content that users delete in claude.ai, deleted remote sessions (sessions that ran in the cloud), and content that your organization's retention policy has removed.

The chat you describe falls in the second group, so it cannot be retrieved. For any content you want to keep in the future, export it through the API while it still exists, before a user, a delete call, or the retention policy removes it.